**Does streaming change fallback when I use a schema?**

*Considering streaming for our JSON endpoint. We use the server-side fallback beta on the Claude API with structured outputs and some strict tools. Do we lose anything?*

Yes, if the requested model or a fallback model is later than Claude 5.5. Streaming adds two situations where you receive the refusal and no further fallback attempt runs:

- The refusal cuts off a strict tool call.
- Text has already been delivered on the stream, and the request has a JSON output format.

The second one bears directly on your endpoint: once text has gone out, a later refusal stands. Both cases are specific to streams. Other schema cases, such as a refusal after output that didn't match the schema, can block a fallback with or without streaming.